**Skipping the tunnel when you already run a worker**

Setting up an MCP tunnel, through which Anthropic reaches MCP servers in your network, is avoidable if your Claude Managed Agents (beta) sessions run in a self-hosted sandbox. Your own process is already executing tool calls locally for those sessions. The tunnel-free approach is to wrap the MCP server as custom tools and have that process, the environment worker, serve them.